**Q: Suppose two clients are attached to one Claude Managed Agents session and both show an approval prompt for the same tool call. With the Python reference custom tool loop, whose answer counts?**

The first one processed. A `user.tool_confirmation` is the event that allows or denies a paused call, and the reference loop treats the first processed one for a call as the decision, regardless of its sender. So a different client can approve the call, and so can an earlier run of your own process from before a restart. If that decision is an allow and your prompt is still open, the prompt ends.

"Processed" matters here. The loop checks `event.processed_at` and skips a confirmation that's merely queued, because the server can still drop it.